**Rolling out an LLM gateway for Claude Code**

An LLM gateway rollout is the work an administrator does to connect an organization's Claude Code users to a gateway, a service that receives Claude Code's requests and forwards them to a model provider. The administrator configures the gateway to forward what Claude Code sends, issues developer credentials, distributes the configuration through managed settings, and verifies the result. The rollout begins with a gateway product that is already deployed and meets Claude Code's gateway requirements. Deploying and operating that product is separate work, done according to its vendor's documentation.